The average score in a prompt evaluation workflow for Claude is the mean of the grader's scores across every question in the eval dataset, and it gives an objective measurement of the prompt. Claude Academy's Building with the Claude API course works through an example with three questions, graded 10 for the math question, 4 for the oatmeal question and 9 for the Moon question. The result is (10 + 4 + 9) ÷ 3 = 7.66.